**Workspace requests with `inference_data_privacy`: pass the beta yourself**

`inference_data_privacy` is set by the workspace requests that attach or detach customer-owned storage in Enterprise Frontier Safeguards (EFS, beta). Anthropic SDKs leave the EFS beta header off these Claude Admin API requests, so your code has to pass `efs-2026-10-01` to the SDK. External Storage requests, which deal with Anthropic's record of your bucket, work differently: there the SDK adds `anthropic-beta: efs-2026-10-01` without being asked.